**Starting a Cloudflare Workers MCP project**

To begin a Model Context Protocol (MCP) server for Cloudflare Workers with the right dependencies already in place, the `build-mcp-server` skill in Anthropic's mcp-server-dev plugin gives a single `npm create` command:

```bash
npm create cloudflare@latest -- my-mcp-server --template=cloudflare/ai/demos/remote-mcp-authless
```

Here `my-mcp-server` is only an example name for the project. The result includes `agents` and `zod` as dependencies, plus a `wrangler.jsonc` that already works. All of this comes from a minimal template, `remote-mcp-authless`.